"What exactly is in this file?" asks the lead of a subtitle-translation tool before letting a replay report be attached to a ticket. The report came from testing whether Claude Fable 5.2 keeps its reasoning across long sessions.

The file is the `--json` output of `drop_block_probe.py`, a script that replays captured requests against the Claude API's `/v1/messages` endpoint to test preserved thinking, the check that a replayed `thinking` block still matches its system prompt, tools and earlier messages. The probe always sends the `thinking-binding-controls-2026-08-01` beta value and works on the first-party API only.

Its JSON records request ids, statuses, entries, headers, digests, token counts and file names. No message content appears, so none of the users' subtitles are in it. One step remains before attaching: search the file for part of the API key or token used in the run.